**Must a big refactor fit inside one context window?**

*I assumed that any job too large for a single context window had to be chopped up by hand, or Claude would lose the thread. Still true?*

That assumption is out of date for Claude's latest models, which handle long-horizon tasks (work that stretches over extended sessions) with strong state tracking. They stay oriented by making incremental progress, advancing a few things at a time instead of attempting everything at once.

The strength shows most across multiple context windows or task iterations. Claude can work on your refactor, save its state, and then carry on in a fresh context window. If your agent harness compacts context or saves it to files, say so in the prompt; otherwise Claude might try to wrap up as the limit approaches.